Expecting to hunt down Google's public signing keys and paste them somewhere, a developer at a moving company sets aside an afternoon. The goal is to let a quote-drafting service on App Engine call the Claude API using its Google service account.

No keys need pasting. With Workload Identity Federation, Google is registered with Anthropic as a federation issuer, meaning the party whose signed identity tokens Anthropic validates. Google makes its OpenID Connect (OIDC) discovery document public, so the issuer uses discovery mode:

```json
{
  "name": "gcp",
  "issuer_url": "https://accounts.google.com",
  "jwks": { "type": "discovery" }
}
```

Here `issuer_url` is the same value that appears as `iss` in Google's tokens, `jwks` selects discovery, and `gcp` is the name in Anthropic's example. Enter these values in the Claude Console's **Connect workload** wizard or send them to the Admin API.